**How to use IDC Quanta when choosing a technology**

The IDC Quanta plugin offers help with technology sourcing, meaning the work of choosing a technology, inside Claude. These steps follow what its Claude marketplace listing describes.

1. **Confirm the subscription.** IDC Quanta requires an IDC subscription, and the sourcing help falls under that requirement.

2. **Find the listing.** The plugin's page is claude.com/marketplace/plugins/idc-quanta, and it carries an "Add to Claude" link. The page names one included item, `idc-quanta`, which it describes as IDC market intelligence and technology sourcing grounded in live IDC data.

3. **Work on requirements.** Requirements are the first of four kinds of sourcing help that the listing names.

4. **Ask for a vendor shortlist.** The shortlist that the plugin helps produce is a scored one.

5. **Get help with an RFP.** An RFP, or request for proposal, is the third item in the listing's sequence.

6. **Prepare to negotiate.** Negotiation preparation is the last of the four.

7. **Look at the citations.** The listing presents IDC Quanta as grounded in live IDC data with cited sources.

Steps 3 to 6 keep the order in which the listing gives them: requirements, a scored vendor shortlist, an RFP and negotiation preparation. Technology sourcing is one of the plugin's two areas. The other is IDC market intelligence, which the same `idc-quanta` item also covers.